**Q: I've connected SSO for our Claude for Government tenant. Where do users begin signing in, and how can I confirm the connection works before announcing it?**

People start from a Claude app or the web portal. Once single sign-on is connected, Claude for Government sends them from there to your agency's identity provider.

To check the connection, open the Single sign-on step of the tenant setup wizard and use **Test sign-in**. It is meant to be used after you connect, and it checks that single sign-on works. Keep in mind that new people also need to match a routing rule, which places them in an organization, before they can sign in.